**Q: Our app bumps `effort` up and down between requests in one Claude Sonnet 5.5 conversation, and we keep losing prompt cache hits. Are we stuck with one level per conversation?**

You aren't. The misses come from changing the top-level `effort` value, which invalidates the prompt cache when it differs between requests. Use a per-message effort change instead. This beta feature sets `output_config.effort` at the message level, shifting the level partway through a conversation while keeping the cache.

Check your thinking mode first, because per-message effort changes require adaptive thinking. If you send `thinking: {"type": "between_tools"}`, the setting that runs Claude Sonnet 5.5 without up-front thinking, a per-message effort that differs from the level in effect returns a 400 error.